**How does `new()` with no arguments know anything about my account?**

*Newbie question! Examples for the Anthropic C# SDK write `AnthropicClient client = new();` with no key anywhere. Is that a shortcut, or does it really work?*

It really works, because the client reads its configuration from three environment variables: `ANTHROPIC_API_KEY`, `ANTHROPIC_AUTH_TOKEN` and `ANTHROPIC_BASE_URL`.

```csharp
using Anthropic;

// Settings come from the environment variables
AnthropicClient client = new();
```

If you prefer to configure it manually, set properties in an object initializer:

```csharp
using Anthropic;

AnthropicClient client = new() { ApiKey = "my-anthropic-api-key" };
```

You aren't forced to pick one style. The SDK accepts a combination of the two approaches, with some settings supplied by the environment and others written in code.